**A conversation about giving Claude Tag its tools**

A new engineer, Priya, was pairing with Tomás on the scripts that call the Claude Tag API.

**Priya:** Start from the beginning. What is Claude Tag?

**Tomás:** It's Claude as a teammate inside Slack. You mention Claude in a channel and get an answer in the thread. The API we use to manage it is in beta and limited to Claude Enterprise organizations.

**Priya:** The ticket says the release channel needs "its tools." How does a script do that?

**Tomás:** With a Claude Tag Bundle, which is a named set of access to our tools. The API attaches a Bundle either to one channel or to a workspace.

**Priya:** Can the script edit what's inside a Bundle?

**Tomás:** Yes. It can change the Bundle's instructions, GitHub repositories, loaded plugins, service credentials, and allowed or blocked domains.

**Priya:** And ordinary settings, where do they sit?

**Tomás:** On three levels. Our organization's Slack defaults in claude.ai come first, workspaces inherit from them, and channels inherit from their workspace. How inheritance works depends on the setting, since each has its own rule.

**Priya:** What else do teams script?

**Tomás:** They turn Claude on just for approved channels, keep the configuration under version control, drive it from Terraform, and audit the settings.

**Priya:** Then could I script hooking up the new Slack workspace too?

**Tomás:** No. Connecting a workspace is among the tasks that you still do in claude.ai.